At a community radio station, a Java agent queues songs in playout software by clicking and typing. After the switch to Claude Opus 5.6, it performs one click per turn, skips the rest, and finds nothing where it used to look up what to do.

Its agent loop, the code that carries out Claude's actions and reports results, predates `computer_toolset_20260801`, the computer use toolset that Claude Opus 5.6 requires. Three changes bring it up to date:

1. Process all `tool_use` blocks in a turn, because Claude Opus 5.6 can send several actions at once.
2. Take the action from each block's `name` (`Name` in C# and Go). The loop should stop reading `input.action`.
3. Copy each block's `toolset_name` onto the result that answers it. Java and PHP spell it `toolsetName`, and C# and Go spell it `ToolsetName`.

Code migrating from `computer_20251124` has further changes to make beyond these three.